`mcp_servers`, the array that defines remote Model Context Protocol (MCP) servers for the Claude Messages API's beta MCP connector, comes with a pairing rule. Every server in it must be referenced by exactly one MCPToolset, the `mcp_toolset` entry in the `tools` array that configures a server's tools. A toolset makes the reference through its `mcp_server_name` field. A server that no toolset references violates the API's validation rules, and so does a server that two toolsets reference.